Greg, a retired teacher, connected his checking and savings accounts to Claude through Personal Finance while on a Pro plan. He is now leaving for good and figures that ending the subscription will disconnect his banks as well.

Cancelling doesn't do that. With Personal Finance in Claude, banks stay linked until the user unlinks them, and Personal Finance can't be opened after the paid plan ends. The order of steps therefore matters for anyone cancelling Claude Pro, Max, or Ultra who doesn't plan to come back: unlink the banks before the plan ends. Greg's cancellation takes effect at the end of his current billing period, so he should unlink both accounts before that date, while his paid plan is still active. The Help Center article "Use Personal Finance in Claude" has more detail.